A subtitle editor for a film distributor compares three translation files and browses folders of episodes. Its assistant opens one file, waits, and opens the next, though none of the reads depends on another.

On the Claude API, the stronger `<use_parallel_tool_calls>` system prompt for Claude 4 and later models addresses this situation directly. It is recommended if the default isn't sufficient for parallel tool use, meaning several tool calls in one response. Its middle teaches through two concrete cases: three files mean three parallel calls, and read-only commands such as `ls` or `list_dir` always run in parallel.

```text
<use_parallel_tool_calls>
For maximum efficiency, whenever you perform multiple independent operations, invoke all relevant tools simultaneously rather than sequentially. Prioritize calling tools in parallel whenever possible. For example, when reading 3 files, run 3 tool calls in parallel to read all 3 files into context at the same time. When running multiple read-only commands like `ls` or `list_dir`, always run all of the commands in parallel. Err on the side of maximizing parallel tool calls rather than running too many tools sequentially.
</use_parallel_tool_calls>
```